# Design note: the options that SEP-2484 turned down

SEP-2484 (created 2026-03-27, status Final) requires a merged conformance scenario and a traceability file before a Model Context Protocol (MCP) Standards Track SEP with observable protocol behavior can be marked `Final`. The traceability file lists each normative requirement with its check or its reason for exclusion. Several other designs were weighed.

## Placing the gate at `Accepted`

An earlier gate would demand tests while Core Maintainers were still deciding whether the feature should be in the specification, so effort would be spent on SEPs that end up rejected. `Final` was chosen because the reference implementation requirement already applies there. By then the SEP has consensus and only implementation work is left.

## Bundling tests with the SEP pull request

The SEP review and the conformance review are separate processes, each with its own maintainers and CI. Requiring the tests in the SEP's pull request would have coupled them, so scenarios are merged in the conformance repository.

## Limiting the rule to "major" SEPs

What counts as major is subjective. The accepted scope asks about observable behavior, which is objective: a conformant peer either can detect the change or cannot.

## Letting conformance maintainers decide what is enough

This option would have handed a veto to a group that was never elected to approve changes to the specification. The traceability file removes the need for such a judge, because the SEP's sponsor can confirm that the file is complete without opening the test code.